Whether a value may be null, and which union type it has, is not a choice left to an agent translating toml 0.10.2 from Python to TypeScript. The agent looks the contract up, and when no entry covers the site it reports an inventory bug, uses the most conservative type, leaves a `TODO(port)` marker and continues without stopping. The lookup file is `migration/inventory.tsv`, as specified by `examples/run1-toml/RULEBOOK.md` in anthropics/code-migration-kit-with-claude-code.